**True or false: running Claude on Amazon Bedrock's `bedrock-runtime` endpoint**

Each statement concerns Claude as served through Bedrock's InvokeModel and Converse APIs. Decide on an answer before reading the explanation.

**1. Enabling Bedrock's invocation logging lets Anthropic read the logged prompts.**
False. The invocation logging service records the prompts and completions tied to your usage, and switching it on grants neither Anthropic nor AWS any access to that content.

**2. A week of logs meets Anthropic's recommendation.**
False. The recommendation is a rolling window of at least 30 days. Its purpose is to let you understand your activity and look into potential misuse.

**3. Token counting is possible, but not for every model.**
True. It is limited to select models, and the call goes to Amazon Bedrock's `CountTokens` API by way of an AWS SDK.

**4. A spending dashboard can read from the Usage and Cost endpoints here.**
False. Usage and Cost is among the API endpoints that `bedrock-runtime` doesn't support. The others are Message Batches, Models, Admin and Compliance.

**5. A user profile ID is passed as an HTTP header.**
False. On this endpoint the ID is placed in the request body.

**6. A correctly placed user profile ID works with any Claude model on Bedrock.**
False. User profiles are supported only on models that accept a user profile ID, so the model has to be checked as well as the placement.

**7. A script can ask the Models endpoint which models to use.**
False. That endpoint is one of the unsupported ones named in the fourth answer.